**Did someone label all that text?**

A developer who once tagged thousands of bird photos by hand is now adding Claude to a birdwatching journal. A teammate asks whether the model's first stage of learning needed similar tagging of correct answers.

The first stage is called pretraining, and it uses a large unlabeled corpus of text. Claude's underlying model is an autoregressive language model: during pretraining it learns to predict the next word, given the text that came earlier in the document.

That answers the teammate's question, though it is only the beginning of the story. Models that have merely been pretrained are not inherently good at answering questions or following instructions. Fine-tuning and RLHF (reinforcement learning from human feedback) are used afterward to refine them, and the large language model that Claude is based on has been through both.